"Learn to work agentically" is the part of Claude Academy's AI Fluency for Scientists (beta) course about handing a whole workflow to an AI and knowing whether the result can be trusted. Its motivation is a limit of chat: the user directs every step, so the AI saves time only while the user is there. Learners finish with a tested skill that does part of their work the way they would, and an agent that reports on their field every week.